**A project file can't bring the connectors back**

Elif maintains a shared repository whose workflow uses claude.ai connectors, the MCP connectors that Claude Code fetches itself. To make sure everyone has them, she committed this to `.claude/settings.json`:

```json
{
  "disableClaudeAiConnectors": false
}
```

One contributor still gets no connectors. It turns out that his `~/.claude/settings.json` sets the same key to `true`.

In Claude Code, a `true` for `disableClaudeAiConnectors` in any settings file applies. A project-level `false` therefore can't override a user-level or managed-level `true`. The value `false` is the same as leaving the key unset, meaning Claude Code fetches connectors unless another settings file or the `ENABLE_CLAUDEAI_MCP_SERVERS` environment variable turns them off.

The contributor has to remove the `true` from his user settings. Had it come from managed settings, the change would have to be made in what the organization deploys.